**The `mcp-tunnel` Secret and the `data/` directory during a setup rerun**

The `mcp-tunnel` Secret (Helm and Argo CD) and the `data/` directory (Docker Compose) can hold a certificate authority (CA) that is already on a Claude Enterprise MCP tunnel. Setup keeps such a CA, so leave the Secret or directory in place whenever you run setup again. An install with another install name uses that name instead of `mcp-tunnel`. Research preview tunnels follow this only on release 3.0.0 or later.